A ski-resort concierge bot has a new client whose infrastructure lead writes, "We'll just use our usual region." The client will host its own storage, and the bot's developer replies asking them to hold off.

With a customer-held bucket in Enterprise Frontier Safeguards (EFS) on Claude Platform, the platform sends two things before the customer picks a region. What it sends depends on the cloud.

If the resort uses Amazon S3, the developer sends the supported AWS regions and the check for an AWS organization policy that blocks Anthropic. If it uses Google Cloud Storage, the developer sends the supported Cloud Storage regions and the organization policies to check.

With those in hand, the resort chooses a region and returns it along with a new bucket name and its cloud account details.